**Q: After years of handling contracts, I'd bet that wrong company names are the top mistake at signing. Does Anthropic's signature-request skill take the same view?**

It does. The first tip in the /signature-request skill, part of the Legal Productivity Plugin in anthropics/knowledge-work-plugins, reads: "Check entity names carefully — The most common signing error is incorrect legal entity names." The ranking is the skill's own claim, offered as a tip.

The same concern appears elsewhere in the skill. Its pre-signature checklist includes "Correct legal entity names on signature blocks", and its description lists verifying entity names before sending as one reason to use it. The advice is to check those names carefully before the document goes out.